**First time hill-climbing a Claude app on an eval. How elaborate should my data split be?**

Let the number of cases decide, and pick the lightest structure that gives a held-out score you can trust. Held-out means the cases whose transcripts the analyzer never reads while proposing changes. The `/claude-api hillclimb` workflow offers three levels:

- **Default:** a train/test split, drawn at random and stratified by `tags[0]`, never by baseline score.
- **Small set or cross-case metric such as ranking:** no split, with repeated runs (reps) to tighten noise and scores labelled directional.
- **Large set (~150+ cases):** an optional validation slice picks the winning round, and test is held back until the end.

For most evals, the third slice isn't worth the extra bookkeeping.